Busisiwe King, a finance manager, keeps a monthly record of requests for higher spending caps and assumed that every entry marked `decision` was approved by her own script. That reading is too narrow. In the Claude API, a spend limit increase request has a `resolution` field that is `null` while the request is pending. Once resolved by anything other than automatic approval, it looks like this:

```json
"resolution": {
  "type": "decision"
}
```

The `decision` type covers an approve or deny call to the API, an admin's action in claude.ai, and an action by Anthropic. It therefore says neither who acted nor whether the answer was yes. The `status` field, `"approved"` or `"denied"`, gives the outcome.